**Q: I'm new to the Playground plugin for Claude Code. In its data-explorer template, are the controls just one long unsorted list?**

No, the template sorts them into groups. The data-explorer template guides Claude in building playgrounds, which are single-file interactive HTML pages, for data queries, APIs, pipelines and structured configuration. Its controls panel has six groups, in this order:

- Source/tables
- Columns/fields
- Filters
- Grouping
- Ordering
- Limits

In a SQL query builder, for instance, the choice of table belongs under source/tables, a WHERE condition belongs under filters, and the result count belongs under limits. The grouped panel sits on the left of the page, beside the formatted output.